**Keeping control of where Claude's memories are stored**

A developer who wants Claude to keep notes between conversations, while owning the storage, gets that arrangement from a tool that runs on the client. Claude asks for a file operation, and the application carries it out. That split makes path checking the application's job: every path needs validation so that a directory traversal attack is blocked. The tool is the Claude API memory tool, in beta as of the Claude Cookbook tutorial dated May 22, 2025. Its type is `memory_20250818` and its name is `memory`, declared in Python like this:

```python
tools=[{"type": "memory_20250818", "name": "memory"}]
```